CVS Health uses Workload Authorization Grant (WAG), an open standard for agent access built on OAuth, to connect agents built on Claude Managed Agents to its internal MCP servers. The company added this setup to its supported reference architecture. Because of that, teams across the organization can build agents without an administrator setting each one up by hand, according to Anthropic's announcement of December 8, 2026.